**Sensitive data, checkable answers and delegated workflows**

How can a scientist get AI help analyzing sensitive data while keeping the data unshared? How should a request be phrased so that the answer arrives with its code, assumptions and sources visible for checking? And once an entire workflow has been delegated, what test shows that the output deserves trust? These three skills are what learners are meant to have by the end of AI Fluency for Scientists, a Claude Academy course in beta.